**Q: The clinical-trial-protocol skill follows NIH/FDA guidelines, so its output counts as an FDA-cleared protocol, correct?**

No. The disclaimer in the clinical-trial-protocol skill, part of the anthropics/healthcare GitHub repository, says the tool provides only a preliminary clinical study protocol based on NIH/FDA guidelines and similar trials. It lists five things that the output does not constitute:

- An official FDA or IRB (institutional review board) determination or approval
- Medical, legal or regulatory advice
- A substitute for professional biostatistician review
- A substitute for an FDA Pre-Submission meeting
- A guarantee of regulatory or clinical success

Drawing on the guidelines shapes the draft, but it gives the draft no official standing with the FDA or an IRB.